**Reference: the opening parts of the default PIA template in privacy-legal**

*When the default applies.* The pia-generation skill, part of the privacy-legal plugin in Anthropic's claude-for-legal repository, writes Privacy Impact Assessments (PIAs). It tells Claude to follow the structure of the seed PIA, the team's own example assessment captured in the plugin's config CLAUDE.md. The skill's default template is used only if no such structure was captured. A work-product header goes at the top, taken from the `## Outputs` section of `~/.claude/plugins/config/claude-for-legal/privacy-legal/CLAUDE.md`, and that header differs by user role.

*Outline.* The default opens with an executive summary, followed by seven numbered sections:

1. Description of processing
2. Lawful basis
3. Data flow
4. Privacy policy consistency
5. Risks and mitigations
6. Data subject rights
7. Recommendation

*Executive summary.* It runs to two sentences, covering what the feature is and whether it is okay. The overall risk rating has four levels, Low, Medium, High and Very high, and the template leaves it for the reviewer to set.

*Section 1.* The description explains the feature in plain English and lists data categories as specific fields, not "user data." It also names the data subjects, states the purpose, and says whether the collection is new or reuses existing data.

*Section 2.* A table gives a basis for each purpose. Legitimate interest (LI) calls for a balancing test summary, and consent calls for a note on how it was obtained.

```markdown
| Purpose | Basis | Notes |
|---|---|---|
| [purpose 1] | [Contract / LI / Consent / etc.] | [if LI: balancing test summary; if consent: how obtained] |
```

*Section 3.* Data flow has five entries: collection, storage, access, sharing and retention. The sharing entry records which data processing agreement (DPA) governs the transfer to third parties.